A service account's name can't be edited in place with the Anthropic Terraform provider, because a rename replaces the account. For an account that a federation rule targets, first add this to it:

```hcl
lifecycle { create_before_destroy = true }
```

Terraform then creates the new account and updates the rule before archiving the old account. Carry out the rename in three applies: turn off deletion protection as a change on its own, change the name, and set `deletion_protection = true` again.